Will a coding model push back when a user blames the wrong module, or will it follow that assumption into a dead end? Can it work from nothing more than a stack trace and the word "fix," inferring what is wanted, locating the root cause and validating its own change? Cursor tests each of these questions with an eval task in CursorBench, its internal benchmark, according to a customer story Anthropic published in July 2026.